To run a script that ships inside the plugin, the sample `lint` command in the `code-quality` example needs a portable way to refer to `scripts/run-linter.sh`. The example, from plugin-dev's plugin-structure skill in anthropics/claude-plugins-official, writes the call this way:

```bash
bash ${CLAUDE_PLUGIN_ROOT}/scripts/run-linter.sh
```

The path begins with a variable instead of a fixed absolute directory, and that variable is `${CLAUDE_PLUGIN_ROOT}`.